Reviewing a draft preview, an associate sees a year-over-year change of -1.1% shown in red. The dip seems minor to him, and he is tempted to ask for a softer color.

Under the earnings-preview-single skill, part of the S&P Global partner plugin in Anthropic's anthropics/financial-services repository, red is correct. Color-coding of the y/y Change column in the Consensus Estimates Table is strictly mechanical, and three CSS classes cover every case:

- A negative value uses `class="neg"`, which is red.
- A positive value uses `class="pos"`, which is green.
- Zero or N/A uses `class="neutral"`.

The sign of the number determines the class, and the skill tells Claude not to override it based on interpretation. It uses his exact case as the illustration: "A -1.1% is ALWAYS red, even if the decline is small."